**Third-party manifests in Claude for M365**

A third-party manifest for Claude for M365 is built for one organization and carries that organization's configuration in a query string, so no two are alike. The differences do not split storage. Browser storage is keyed to an address made of scheme, host, and port, and a query string is not part of it. Every third-party manifest therefore uses the same store on a device as every other Claude for M365 install.